GitHub Discussions in the modelcontextprotocol/modelcontextprotocol repository hold the announcements of the Model Context Protocol (MCP) project, plus its meeting agendas and notes, which sit in the Meeting Notes categories. Opening a discussion is limited to people with write access to that repository. Ideas, feature requests and questions do not begin there; they start on the MCP Discord.